A startup script that Wanjiru has used for months to launch remote Claude Code sessions suddenly quits with an error. The script passes an option that she believed kept those sessions in a sandbox.

Claude Code 2.1.300 removed the `--sandbox` and `--no-sandbox` flags from `claude remote-control`. The flags had no effect, so Wanjiru's option was never doing what she thought. Passing either one now makes the command exit with an error.

Two edits repair her setup. First she drops the flag from the script:

```bash
claude remote-control
```

Then she sets `sandbox.enabled` in her Claude Code settings, which is the way to sandbox these sessions. A script that passed `--no-sandbox` hits the same error and needs that flag removed too.